**I copied my Agent Battle folder to a second laptop and ran setup there as well. Is that why the log now says `superseded by another registration`?**

Yes, that is the cause the `cwc-fix` command in anthropics/cwc-workshops gives for this message. It appears among the `[relay]` lines in `/tmp/mc-bot.log` when setup has been run on two machines that share the same copied repo or key. The remedy is to delete the relay key file and restart:

```bash
rm .relay-key && ./setup.sh --restart
```

This mints a fresh key on the machine where you run it.